Include `effort_default` in any model entry that you add to a self-hosted Claude Managed Agents server, for instance one added so that a newer model works without the provider's model list. The field gives the model its own default effort level. When an entry omits it, the model can inherit the default effort level of an earlier model. Restart your servers once the entry is in the settings.